Beta tracing in Claude Code was improved in version 2.1.101 to honor three variables:

```
OTEL_LOG_USER_PROMPTS
OTEL_LOG_TOOL_DETAILS
OTEL_LOG_TOOL_CONTENT
```

With this change, sensitive span attributes (the data attached to the spans that make up a trace) are no longer emitted unless the user has opted in to them.